A district technology specialist fields a ticket: one teacher's lesson packet arrived as Word files, and a colleague's arrived as editable pages. Nobody picked a format, so what decided it?

Step 5b of Anthropic's `k12-lesson-plan-creation` skill decides from the tools present in the conversation. Claude checks whether its artifact tool can create an artifact from a published type and, if it can, looks at the type list. It takes the first case that applies and reads the matching instructions file:

- Design is in the type list: Claude reads `rendering/claude-artifact.md`.
- Design isn't listed, or there is no such tool: Claude reads `rendering/docx.md`.

The first route yields Claude Docs and Design pages, and the second yields Word documents. Both routes build from the same baseline file, `lesson.json`, and every document is made in the same turn.